**Before adding a connector whose sign-in server Anthropic can't reach directly**

Sign-in needs extra thought on a Claude Enterprise MCP tunnel when the OAuth authorization server sits in your network or shuts out Anthropic with a source-IP allowlist. Lacking a tunnel route, it calls for OAuth sign-in setup, which replaces the usual connector steps. Routed but without split metadata, it calls for the Tunnel OAuth configuration, also as a replacement. Routed with split metadata, the usual steps work after one check, because a missing hostname can make sign-in fail. Open the MCP server's `/.well-known/oauth-protected-resource`, and edit it unless the route's hostname is listed in `authorization_servers`.